Logins, logouts, updates to account settings and changes to workspaces appear in the audit activity feed available to Claude Platform admins, along with other organizational audit events. A user's interactions with the model do not appear there, and neither do model activities, because Anthropic classes both as inference activities and the feed omits them. Anthropic stated this boundary on March 30, 2026, when it announced the Claude Platform Compliance API.